Three workspaces are candidates for a fitness-coaching app's new encryption key: the Default Workspace, a year-old one called `coaching` that holds plenty of data, and one that doesn't exist yet. The developer leans toward `coaching`, expecting its contents to move under the company's key.

With customer-managed encryption keys (CMEK) on Claude Platform on AWS, the candidates sort out this way:

- **Default Workspace:** not allowed. A CMEK key can't be attached to it.
- **`coaching`:** allowed as long as it has no key attached yet, but its existing data stays under Anthropic's key.
- **A new workspace:** the ideal choice, because it has no existing data to be left under Anthropic's key.

The developer's expectation about `coaching` is therefore mistaken: attaching a key doesn't move what is already there. She creates a fresh workspace and attaches the AWS KMS key to that.